**`batches.results` in the Claude API Rust SDK**

`batches.results(&batch.id)` opens the results of a Claude message batch as a stream. Rust code pulls items from it with `try_next().await?` until no more remain. Every item is a result line with two fields: `custom_id`, the identifier given to the request at creation, and `result`, the outcome of that request in the Message Batches API.

```rust
let batches = client.messages().batches();
let mut results = batches.results(&batch.id).await?;
while let Some(line) = results.try_next().await? {
    let id = line.custom_id;
    // match on line.result
}
```